Human approval can stand in front of a deploy job's access to the Claude API. In GitHub, configure required reviewers on the deployment environment, for example `production`. On the Anthropic side, scope the Workload Identity Federation rule so that it matches only GitHub Actions identity tokens whose subject names that environment, by setting the rule's `subject_prefix`:

```json
"subject_prefix": "repo:your-org/your-repo:environment:production"
```